An empty string, a string longer than 256 characters, text with whitespace at either end, text starting with `anthropic:` in any letter case (such as `Anthropic:`), and text containing control, line-break, invisible or blank-looking characters are all unacceptable as project tag values. Non-string input fails as well, except that `null` on a project's tags removes a key's value. The Claude Admin API for project tags, a beta for eligible Claude Enterprise organizations, rejects these cases with HTTP 400 and the error code `invalid_tag_value`.